**Sorting the keys in our secrets vault: which ones can manage the org?**

*We hold an Anthropic admin key, an organization-scoped key tied to a service account, and several workspace-scoped keys. Which are usable on the Admin API?*

The first two are. Most `/v1/organizations/*` endpoints accept an Admin API key (`sk-ant-admin...`), and they also accept an organization-scoped API key linked to a user or a service account. Your workspace-scoped keys are limited to a single endpoint in that family, `GET /v1/organizations/me`, and fail on the rest. None of the three kinds reaches the OAuth-only endpoints (service accounts, federation issuers and federation rules) or can create, change or delete a telemetry destination. Those requests call for an `org:admin` OAuth token.